**A template with one line too many**

An engineer at a crowdfunding site drafts starter files for new Claude Managed Agents projects. In the one describing where credentials are kept, she adds a placeholder line for an API key.

That line should come out. A vault is a container for credentials, and the file that `ant apply` reads describes only the container. `ant apply` is the command of Anthropic's `ant` CLI (2.18.0 or later) that syncs repo files to the Claude API. The vault file holds `display_name`, plus metadata if wanted, and never a credential:

```yaml
# vaults/team.yaml
display_name: Campaigns team
```

Applying the file creates the vault and records its ID in `claude-lock.json`. Credentials have a separate command, `ant beta:vaults:credentials create`.